**Limitations of the tres-cost-basis skill**

The tres-cost-basis skill in the TRES Finance plugin for Claude Code lists five cost basis features that exist in the TRES backend but are not exposed through the MCP GraphQL API, so the skill cannot perform them. They are the per-wallet reallocation flow, viewing raw inventory queue details, short position / loan queue management, cost basis calculation internals, and internal transfer cost basis mapping. For any of them, Claude is told to direct the user to the TRES Finance dashboard or to suggest exporting the relevant cost basis report for offline analysis.